The initiating-coverage skill's Task 3 workflow, in Anthropic's financial-services repository, sets five criteria for choosing peers in a comparable companies analysis. Being in the same industry or sector is the primary requirement. Beyond that, a peer should have a similar business model, a comparable size measured by market cap and revenue, a similar growth profile and similar geographies.